Bird sightings logged by volunteers get summarized by a Python job on GKE with Workload Identity. Its maintainer has connected the Google service account to Anthropic in the Claude Console and now needs client code that signs in with that identity.

The Anthropic Python SDK does this through Workload Identity Federation, using `WorkloadIdentityCredentials`:

```python
import os
import anthropic
import google.auth.transport.requests
import google.oauth2.id_token
from anthropic import WorkloadIdentityCredentials

AUDIENCE = "https://api.anthropic.com"


def fetch_google_identity_token() -> str:
    request = google.auth.transport.requests.Request()
    return google.oauth2.id_token.fetch_id_token(request, AUDIENCE)


client = anthropic.Anthropic(
    credentials=WorkloadIdentityCredentials(
        identity_token_provider=fetch_google_identity_token,
        federation_rule_id=os.environ["ANTHROPIC_FEDERATION_RULE_ID"],
        organization_id=os.environ["ANTHROPIC_ORGANIZATION_ID"],
        service_account_id=os.environ["ANTHROPIC_SERVICE_ACCOUNT_ID"],
        workspace_id=os.environ.get("ANTHROPIC_WORKSPACE_ID"),
    ),
)
```

The provider takes no arguments and is passed as the function itself, without parentheses, so the SDK can call it again before expiry. The rule, organization and service account IDs are read with `os.environ[...]`, and the workspace ID with `os.environ.get(...)`. Requests then go through `client.messages.create`, for example with `model="claude-opus-5-6"`.